**Showing different MCP tools to callers with different scopes**

Two callers with different granted scopes can legitimately see different tools from the same Model Context Protocol (MCP) server. Although MCP 2026-07-28 prohibits a tool set that differs by connection, credentials arrive as per-request input, so filtering by them does not rely on connection state. A server may therefore leave out any tool that the caller's scopes do not permit. This optional (MAY) authorization-based variation applies to the set returned for a `tools/list` request.